Eight agent skills cover ONLYOFFICE integration work in one Claude marketplace listing. Embedding ONLYOFFICE Apps is handled by `apps-embed-sdk`, Apps plugins by `apps-plugin-sdk`, and React 19 screens by `apps-ui-kit`. The Document Editor's API contract falls to `doceditor`, whole sample integrations to `doceditor-integration`, and add-ons inside the editors to `doceditor-plugins`. Server-side document generation belongs to `web-builder`, and format conversion to `web-converter`. The plugin that lists all eight is ONLYOFFICE Developer Tools.